Suppose you imported your Claude for Government Web data into Claude Desktop on a new computer, and now you bring in the zip file from your old one. Some projects may exist in both sources, and the app shows you which ones. Using the two imports together is supported. To end up with a single copy of each overlapping project, choose **Merge into existing**.